Three mandatory strings and one optional string describe a remote Model Context Protocol (MCP) server to Claude's Messages API. The mandatory ones are `name`, `url` and `type`, where `type` currently accepts just `url`. The optional one is `authorization_token`. Together they form a server definition, which belongs in the `mcp_servers` array of the beta MCP connector. A complete one reads `{"type": "url", "url": "https://example-server.modelcontextprotocol.io/sse", "name": "example-mcp", "authorization_token": "YOUR_TOKEN"}`.